Year-end is close, and a museum's developer would like twelve months of Claude spend per exhibition from a single call. She reasons that filtering to one claude.ai project, or asking for tokens instead of cost, might permit a longer window.

Neither does. In the Usage and Cost Analytics API, a request grouped by project, by project tag (a label such as `cost_code`), or by both can cover up to 31 days. That ceiling also holds when a project or project tag filter is added, when `time_bucket_width` is `1d`, and when the parameters go to the usage endpoint. Her script therefore requests one month at a time, changing both `starting_at` and `ending_at` on each pass.

Shorter time buckets and other dimensions have separate limits. The feature is in beta and available only to Claude Enterprise organizations with access to project tags.